**A document translator sees 404 on uploads and 403 elsewhere**

An agency builds a document translation service. Code in the agent's `limited` cloud sandbox uses a client company's API key, and uploads begin returning 404 while message requests return 403. The developer suspects two separate bugs.

There is one cause. In Claude Managed Agents (beta, header `managed-agents-2026-04-01`), these calls fail from a `limited` cloud sandbox when the key's owner is an organization other than the session's:

| Call | Error |
| --- | --- |
| File upload and download requests | 404 |
| Other Files API requests | 403 |
| Messages API, Message Batches API, Models API and similar requests | 403 |

The errors reach sandboxes in stages from December 14, 2026. The developer confirms who owns the key, then moves the calls that use the client's key out of the sandbox, including those that still succeed.